**`bun test` with a file path in the Claude Code base action**

`bun test` runs the tests of the Claude Code base action, the GitHub Action in the `base-action` directory of anthropics/claude-code-action. Passing a test file's path to the command runs that specific file. The action's CLAUDE.md gives this example under its action testing commands:

```bash
bun test test/prepare-prompt.test.ts
```

Here `test/prepare-prompt.test.ts` is the path of the single file that Bun is asked to test.